Sending `user.interrupt` to a Claude Managed Agents session asks the running agent to stop. It needs no dedicated method: it is a normal event, passed to the same `events.send` call that carries other client events. In the TypeScript SDK, where sessions live under `client.beta`:

```ts
await client.beta.sessions.events.send(session.id, {
  events: [{ type: 'user.interrupt' }],
})
```

The call returning does not mean the agent has halted. The session continues until it reaches a safe boundary, and only then goes idle.